**Claude made a report in one of my project's tasks. Since projects are never auto-deleted, the report is safe, right?**

Only if Claude saved it in one of the project's folders. Automatic deletion of idle sessions in Claude Desktop on third-party (3P) keeps each project with its files, instructions, and memory, and it keeps your own user memory as well.

A file that Claude made in one of the project's chats or tasks and didn't save in the project's folders is treated differently. It counts as an output of that chat or task, so the app deletes it together with the session, even though the project itself remains.